A week has passed without the daily stem-price roundup that a florists' wholesale portal promises its buyers. The job is not paused and fires on time, yet no session ever appears.

It is a scheduled deployment in Claude Managed Agents (beta), created with `async_tools: {type: "enabled"}`. That setting gives each run's session async tools, which change how a client answers tool calls. Listing failed runs with the Python SDK, which sets the `managed-agents-2026-04-01` header, shows the cause:

```python
for run in client.beta.deployment_runs.list(deployment_id=deployment.id, has_error=True):
    print(run.created_at, run.error.type, run.error.message)
```

A run that can't have async tools fails with `session_creation_rejected_error`, and this failure does not pause the deployment, which is why the job looks healthy. When runs keep failing this way, update the deployment with:

```json
{"async_tools": {"type": "disabled"}}
```

No unpause call is needed afterwards, since the schedule never stopped.